**Q: My understanding is that Tekton had the model check its own reconstructions with separate sub-agents. Correct?**

Yes. Verification in Tekton, the 3D reconstruction platform that won the Claude Opus 4.8 Build Day hackathon, ran entirely on Claude Opus 4.8. Independent verifier sub-agents graded each reconstruction, each working in an isolated context window. Self-correction loops then rechecked where components had been placed, repeating until all 20 tests passed. The standard for every build was the historical record and its citations, so that the finished model follows the documented rules for how the structure was originally built.